**One of our team leads wants to set up Claude in her own Slack channels, but I don't want to make her an Owner. What are my options?**

Name her a channel manager. In Claude Tag, a channel manager is a member of your Claude organization who is named to set up specific channels without holding the Owner role. For each channel assigned to her, she can do three things. She sets the default model. She adds repositories, limited to those that her own GitHub account is an admin of. She also manages credentials and plugins in the channel's own bundle, a bundle being the named set of connectors, repositories, allowed domains, plugins, and instructions Claude uses for one kind of work.